Before a strategy offsite, Kwame needs to work out how a publicly traded rival describes itself to buyers. He has skimmed its homepage and wonders where else its story shows up.

Five places to extract a competitor's positioning are named in the competitive-brief skill, which belongs to Anthropic's product-management plugin. Positioning here means the target customer, category claim, key differentiator and value proposition. The places are:

- The homepage headline and subheadline
- The product description on app stores or review sites
- Sales pitch decks, which are sometimes leaked or shared by prospects
- Analyst briefing materials
- Earnings call language, for public companies

Kwame has covered the first item. Since his rival is public, its earnings calls are available to him; that item would not apply to a private company. A pitch deck turns up only sometimes, for instance when a prospect passes one along.